`session_id` means different things depending on the Inference hooks request (Claude Enterprise only). When set, it's identical on a prompt frame and on the tool call frame that lists Claude's resulting tool calls, though the latter has a separate, opaque `request_id`. On a file frame, sent for an upload under the beta file checks, it's just the conversation identifier the app sent, or `null` without a session. There it proves neither that the conversation exists nor that the member owns it, so keep it out of rules.